The per-member config.toml was the supported way to configure the Claude Science desktop app across an organization. Admins deployed it through an MDM (mobile device management) or endpoint tool to `~/.claude-science/config.toml` on macOS and Linux, or `%USERPROFILE%\.claude-science\config.toml` on Windows. The app didn't read a system-level managed-preferences file or registry policy keys, so no operating system offered a native MDM configuration channel for it. The standalone app has since closed: access ended December 16, 2026 (January 8, 2027 for Enterprise), and Claude Science is now in Claude.